**Q: New video and image models keep coming out, and each one sets our release back. Has any startup said Claude Code helps with that?**

A: Higgsfield has. In "The Claude Code guide for startups" (Michael Segner, August 20, 2026), Higgsfield co-founder and CEO Alex Mashrabov said new video and image models arrive constantly, and each requires new skills, evaluations, routing logic and production testing before deployment. By his account, Claude Code compressed that cycle from days to hours, which let Higgsfield identify issues in production and deploy fixes in the same session. He tied the gain to company size: "When you're competing against companies with 10x the headcount, that kind of leverage changes everything."